Before a training session, Amara, a call center team lead, has a photo of a dense handbook page with a diagram on it. She needs one answer from it and has no use for a full copy of the page.

Claude goes beyond transcription and answers specific questions about information in unstructured documents, a task called document QA (question answering). The question simply takes the place of a transcription instruction. The Claude Cookbook shows this with the Anthropic Python SDK and `claude-opus-5-5`:

```python
message_list = [{"role": "user", "content": [
    {"type": "image", "source": {"type": "base64", "media_type": "image/jpeg", "data": page_base64}},
    {"type": "text", "text": "Which is the most critical issue for live rep support?"},
]}]
response = client.messages.create(model="claude-opus-5-5", max_tokens=2048, messages=message_list)
```

`page_base64` is the base64-encoded page image, and `client` is an `Anthropic()` instance. Claude answered from the hierarchy-of-importance pyramid shown on that page, naming Product Quality/Liability Issues. Amara substitutes her photo and her own question.